**Planning a migration: which Claude models still take `BudgetTokens` from the C# SDK, and which reject it?**

The fixed thinking budget, written `new ThinkingConfigEnabled { BudgetTokens = N }` in the Anthropic C# SDK, has a different status depending on the model:

| Models | Status of the fixed budget |
|---|---|
| Fable and Mythos 5/5.1/5.2, Opus 4.7+, Sonnet 5+ | Removed; sending it returns a 400 |
| Opus 4.6, Sonnet 4.6 | Deprecated |
| Older models | Still how thinking is enabled |

For the first two rows, the replacement is adaptive thinking, in which Claude decides when and how much to think. Change the `Thinking` property of `MessageCreateParams` to:

```csharp
Thinking = new ThinkingConfigAdaptive { Display = Display.Summarized },
```

Code that keeps a budget on Opus 4.6 will start returning a 400 once it is pointed at Opus 4.7.